**Worked example: renewing an expired Zoom MCP access token**

A developer uses the partner-built Zoom plugin from Anthropic's knowledge-work-plugins repository with Claude Code and injects tokens through environment variables. The configuration holds the five variables listed in the plugin's MCP OAuth setup guide: `ZOOM_CLIENT_ID`, `ZOOM_CLIENT_SECRET`, `ZOOM_MCP_ACCESS_TOKEN`, `ZOOM_DOCS_MCP_ACCESS_TOKEN` and `ZOOM_REFRESH_TOKEN`.

More than an hour has passed since authorization. The guide says that a Zoom OAuth access token expires after about 1 hour, so the developer turns to the refresh flow, in which the `refresh_token` is exchanged for two new values: an `access_token` and a replacement `refresh_token`.

The exchange is a POST to Zoom's token endpoint. The client ID and secret go in as basic auth, and the request body names the grant type and the current refresh token:

```bash
curl -X POST https://zoom.us/oauth/token \
  -u "CLIENT_ID:CLIENT_SECRET" \
  -d "grant_type=refresh_token&refresh_token=YOUR_REFRESH_TOKEN"
```

The refresh succeeds, and the developer follows the guide's instructions for that case. The stored access token is replaced. So is the stored refresh token, and the one sent in the request is now regarded as spent. Next comes the client update:

```bash
export ZOOM_MCP_ACCESS_TOKEN="YOUR_ACCESS_TOKEN"
```

Because the tokens arrive through environment variables, the developer restarts Claude Code; re-enabling the plugin is the alternative that the guide allows. As a last check, the developer runs `recordings_list`, the simple tool that the guide suggests for verifying that a token has the correct MCP scopes.